Which Haiku model can think after each tool result without a beta? The Messages API answer doesn't change across Claude Platform on AWS, Claude Models on Google Cloud (Anthropic managed), both Amazon Bedrock platforms (plain and bedrock-runtime) and the Claude API. Claude Haiku 4.5 falls short of the requirement, since its interleaved thinking is a beta that runs only with extended thinking, a deprecated feature. The model with available status on all five is Claude Haiku 5.5.